A candle maker sells through an online shop and has not linked any bookkeeping software. He wonders how much he will have to explain about where he operates and how he gets paid.

The smb-onboard skill in Anthropic's Small Business plugin covers this case. If no accounting ledger is connected but a storefront or point-of-sale connector is, the skill tells Claude to read the shop record instead. For Shopify that is `get-shop-info`, which gives country and currency. For Square it is the merchant record, reached via `make_api_request`, with the fields `country` and `currency`. The storefronts are treated as peers, so Claude reads whichever one is connected.

Neither record holds a financial year end. Claude therefore asks for that single field during the interview, with the question "When does your financial year end?", and does not re-ask the candle maker for country or currency.